The lead of a small integrations team wants to know the soonest an MCP feature they use could vanish from the specification. He assumes it disappears on the day the waiting period ends.

SEP-2596, the Model Context Protocol's deprecation policy (created 2026-04-17, Final), defines a term for this: earliest removal. A Deprecated feature first sits through its minimum deprecation window, the number of months set in its deprecation SEP. Its earliest removal is then the first specification revision released as Current on or after the date that window elapses. The point is a revision release, so nothing leaves the specification in between.

It is also only a floor. Core Maintainers decide the actual removal, and a feature may stay Deprecated much longer. Existing implementations SHOULD still migrate before the earliest removal date. The current specification and changelog remain the authority on present requirements.